A game studio's tools programmer has one JavaScript file with an idea for customizing Claude Code and wants to know what else has to sit around it. The packaging is a mod, which is a Claude Code plugin directory. Three files are required:

```text
my-mod/
  .claude-plugin/plugin.json
  hooks/hooks.json
  hooks/register.js
```

The first, `.claude-plugin/plugin.json`, is the plugin manifest. Being a mod adds no required fields to it, so the programmer writes it as for any plugin. The second, `hooks/hooks.json`, points to the code through its `modules` array. The third is the hooks module itself, the mod's entry point, which exports `register(on, options)`. The name `hooks/register.js` is an example of what that module can be called. The programmer's existing file becomes this module once it exports that function.